Simone is leaving her catering company for a week's holiday. Her business partner relies on the sales forecast she shares, and she worries that an unattended process could alter it or email a client while she is away.

Standing mode, the scheduled CRM sweep of the crm-autopilot skill in Anthropic's small-business plugin, lists five things it must never do on its own:

- Change a deal stage, because stage drives forecasts the owner reports to other people.
- Close a deal or mark it lost.
- Create a deal.
- Send a follow-up.
- Delete anything.

The skill has Claude propose each of these actions and wait for the owner. Its stated point is that the owner can ignore a standing run for a week without anything irreversible happening. When Simone returns, any drafted follow-ups and proposed changes will be waiting for her decision.